# Worked example: answering three tool calls in one Claude API turn

Suppose a Claude API response has `stop_reason` of `tool_use` and three `tool_use` blocks for tools that your code runs. Their `id` values are `toolu_01`, `toolu_02` and `toolu_03`. The first tool returns a weather reading, the second hits a network error, and the third finishes with nothing to report.

Three calls require three `tool_result` blocks in the next `user` message, including one for the failure:

```json
{
  "role": "user",
  "content": [
    {
      "type": "tool_result",
      "tool_use_id": "toolu_01",
      "content": [
        { "type": "text", "text": "The weather is" },
        {
          "type": "document",
          "source": { "type": "text", "media_type": "text/plain", "data": "15 degrees" }
        }
      ]
    },
    {
      "type": "tool_result",
      "tool_use_id": "toolu_02",
      "content": "ConnectionError: the weather service API is not available (HTTP 500)",
      "is_error": true
    },
    {
      "type": "tool_result",
      "tool_use_id": "toolu_03"
    }
  ]
}
```

Each block sets `type` to `tool_result` and copies the `id` of the call that it answers into `tool_use_id`. That value is how a result is matched to its call.

The first result uses the list form of `content`, joining a `text` block with a plain-text `document`. An `image` block can sit beside text in the same manner, for example with a `source` whose `type` is `base64` and whose `media_type` is `image/jpeg`. The block types available in a list are `text`, `image`, `document` and `search_result`.

The second result uses the string form and sets `is_error` to `true`. That optional flag marks a tool that failed, and it also serves for a call that was invalid.

The third result omits `content`, which is optional. A block with just `type` and `tool_use_id` is a valid empty result.